**The `/sandbox` command in Claude Code**

`/sandbox` turns Bash sandboxing on for one project. Here a project means the folder you started Claude Code in, or the git repository that contains that folder. The command opens a panel where you pick a sandbox mode, which sets how often Claude Code asks you to approve sandboxed commands. Claude Code saves your pick in the project's `.claude/settings.local.json` file.